**Keeping a chosen effort level when a session swaps models**

Overriding the model for one session in Claude Managed Agents (beta) drops the effort level configured on the agent. A CreateSession request whose `agent` has `type: "agent_with_overrides"` and a `model` override gets no inheritance for this setting: with nothing specified in the override, the override's model runs at its own default effort level. A specific level can still be had, because a value written inside the override is applied. To keep the agent's level or choose another, repeat it as the `effort` key of the `model` override object, next to `id`.